**First time touching the analytics endpoints from Python. How do I ask for one month of cost split by tag, including work outside projects?**

Set `ANTHROPIC_API_KEY` to your Analytics API key, then call the Usage and Cost Analytics API's cost list method, grouped by the tag. This request covers December 2026 across projects, chats, and sessions:

```python
import anthropic

client = anthropic.Anthropic()

rows = client.beta.organization.analytics.cost.list(
    starting_at="2026-12-01T00:00:00Z",
    ending_at="2027-01-01T00:00:00Z",
    group_by=["tags.claude_apps[cost_code]"],
    limit=1000,
)
```

Here `cost_code` stands in for a tag key, so substitute your own wherever it appears. Leave `claude_apps` exactly as written. Amounts in the response are in cents. Reports that include chat and session tags are in beta for eligible Claude Enterprise organizations.